# How to retrieve a federation issuer from the Claude API with curl

A federation issuer is an external OIDC identity provider that your organization has registered with the Claude API. These steps fetch one of them through the Get Federation Issuer endpoint.

**1. Get the right credential.** The endpoint needs an OAuth access token that carries the `org:admin` scope. An Admin API key will not be accepted. There are two ways to obtain a suitable token: through a workload identity federation rule, or by logging in with this command:

```bash
ant auth login --scope org:admin
```

**2. Find the issuer's ID.** Federation issuer IDs begin with `fdis_`, as in `fdis_01SDCCSbTxrXDpWc1phhtcfK`. The ID is a string, and it fills the `federation_issuer_id` path parameter at the end of the URL. Put it in a shell variable:

```bash
FEDERATION_ISSUER_ID=fdis_01SDCCSbTxrXDpWc1phhtcfK
```

**3. Send the request.**

```bash
curl https://api.anthropic.com/v1/organizations/federation_issuers/$FEDERATION_ISSUER_ID \
    -H 'anthropic-version: 2026-10-21' \
    -H "Authorization: Bearer $ANTHROPIC_API_KEY"
```

The variable name `ANTHROPIC_API_KEY` can mislead here. Whatever the variable is called, the value sent after `Bearer` must be the `org:admin` OAuth access token from step 1.

The first header in the command, `anthropic-version`, is an optional string on this endpoint. The command above includes it with the value `2026-10-21`.